**Q: Concrete examples of sequential agent workflows?**

Anthropic gives three in its March 2026 article on common workflow patterns for AI agents, noting that sequential workflows (tasks executed in a fixed order) work well when each step involves genuinely different work. One is generating marketing copy and then translating it into multiple languages. Another is extracting data from documents, validating it against a schema, and loading it into a database. The third is a content moderation pipeline that extracts content, classifies it, applies moderation rules, and then routes it appropriately.